**KYC Screener managed-agent template: what it does**

The KYC Screener (`kyc-screener`) is a managed-agent template in Anthropic's `anthropics/financial-services` GitHub repository. It does four jobs: it parses onboarding documents, runs the rules engine, screens for sanctions and PEP matches, and flags gaps. Its output on risk is advisory. The template's README lists this under "Not guaranteed": "this agent recommends a risk rating; the compliance officer decides."